# Elastic Cloud Serverless in the Claude Marketplace

Elastic Cloud Serverless is a plugin in the Claude marketplace for people who keep data in an Elastic Cloud Serverless project. It connects Claude to that project so that the user can search and analyze the data using natural language. The marketplace listing introduces it with the tagline "Search, Observe, and Protect your Elasticsearch Data" and offers an "Add to Claude" link.

The listing names six activities that the plugin supports. A user can run ES|QL queries, explore indices, investigate logs, manage cases, create visualizations and orchestrate workflows. The list ends with "and more," so these six are presented as examples and not as the full extent of the plugin. According to the listing, all of this is powered by Kibana's MCP Server.

A second part of the listing gives the plugin's tools by name. There are 21 of them, and each name begins with one of two prefixes. Fourteen names start with `platform_core_`, among them `platform_core_search` and `platform_core_execute_esql`. The remaining seven start with `platform_workflows_`, for example `platform_workflows_validate_workflow`.

The description can therefore be read in three layers: the user works in natural language with Claude, Kibana's MCP Server powers the plugin's functions, and the data being searched and analyzed belongs to the user's own Elastic Cloud Serverless project.